A demo impressed the team at a SQL report builder: two Claude models working together outscored one model at its out-of-the-box setting. The lead developer is ready to ship the pair.

One data point at default effort is too low a bar. Effort is a per-request setting that trades cost for intelligence, so a single model produces a whole curve of score against spend as effort moves between levels such as `low`, `medium` and `high`. A multimodel configuration, whether an advisor or an orchestrator design, must beat that entire curve.

Building the curve requires outcome checks written per task. For reports, a correct row count works. Other products might use passing tests or a closed ticket. Record cost per task next to each score, baseline the model tiers across effort levels, and then place the pair on the same plot.